`instanceof MessageParam` evaluates to false in the Claude API PHP SDK for API version `2026-10-21`, since no object is a `MessageParam` any more. Type declarations are affected too: where a parameter type or a return type names `MessageParam`, PHP throws a `TypeError`. Replace the name with the three role classes for user, assistant, and system messages:

```php
// Before
function send(MessageParam $message): void {}

// After
function send(UserMessageParam|AssistantMessageParam|SystemMessageParam $message): void {}
```